To avoid a failed setup run later on, ask who created the certificate authority (CA) of your running Claude Enterprise MCP tunnel install, not whether a token is still valid. If the setup component created it, a future run can fail unless the TLS-intercepting forward proxy's CA is in place. Choose the images to rebuild as you would for an install with a setup token, which always includes `tunnel-gateway`, even though the setup token has been revoked.